# Code review: adding custom rules for the security-guidance plugin

**Change under review:** a pull request adds `.claude/security-patterns.yaml` to the repository. It is a project-scope rule file for security-guidance, the Claude Code plugin that has Claude review its own changes for vulnerabilities. The description also asks whether the team can run an extra check of its own after each file edit.

**Comment 1: the file format.** This file only takes effect on machines where Python can import PyYAML. If PyYAML is not importable, the plugin ignores `security-patterns.yaml`, so a teammate in that situation would work without these rules. The fix for that case is to use `security-patterns.json` instead, and I suggest converting the rules now so that nobody depends on PyYAML being present.

**Comment 2: where to look if something is missing.** Please add a line to the contributing guide pointing people to `~/.claude/security/log.txt`. The plugin writes its runtime diagnostics there, and anyone whose security reviews are not appearing should read that log before anything else.

**Comment 3: the extra check.** Yes, and hooks are the way to do it. A hook runs your own code at a specific point in Claude's loop, and Claude Code lets you build checks at the same lifecycle points that security-guidance uses. The plugin performs its per-edit pattern match with `PostToolUse` on `Edit`, `Write` and `NotebookEdit`, and its end-of-turn diff review on `Stop`. A check that should follow each edit fits `PostToolUse`. I would put it in a separate pull request.

**Verdict:** changes requested for the file format.